**Setting a keep threshold above eval noise**

A change whose effect is smaller than an eval's noise gets kept or reverted largely by chance. When improving a Claude-powered app round by round against a fixed eval, the threshold for keeping a change therefore belongs outside the noise floor. One measure of that floor arrives without extra work: scoring unchanged code again as a control shows how frequently results flip with nothing altered. This by-product of the no-change control re-run is an estimate of the same-environment flip rate.